**Being notified when external storage fails or recovers**

An application that wants to learn about an external storage failure, and later about its recovery, can rely on webhook events for each. The Anthropic TypeScript SDK gained those events on 2026-11-23, in the same release that put the External Storage resource into the beta of the Admin API. That release was 1.13.0.